**Telling which Code tab layout Claude Desktop is showing**

Start a new session in the **Code** tab of Claude Desktop and look at where the environment, the setting for where Claude runs, appears. When it sits over the prompt box, together with any project folder or repository choice, while permission mode and model sit in the row below, two things will be missing: the session details panel, and saved local and SSH environments. This arrangement is called the earlier layout, as opposed to the layout with the environment under the prompt box.